**Loading a skill that was never listed**

A user, server instructions or another skill may hand the model a skill URI missing from the host's registry, since Model Context Protocol (MCP) servers can return empty or partial `skills/list` results. No extra tool is needed. When `read_skill` is called with a server and URI pair the registry does not know, the host asks the server for that skill's entry and then registers, verifies and approves it just as it would a listed skill; an error comes back if the URI is not served as a skill. That request is `skills/get`, per the host guidelines of SEP-2640 (MCP Skills Extension, created 2026-04-23).